**Do tools in a self-hosted Claude Managed Agents sandbox get reduced permissions automatically? I figured the platform restricted them.**

No. In a self-hosted sandbox for Claude Managed Agents (beta), tools execute with the same permissions your process holds. Anthropic's security boundary ends at the sandbox, and isolating tool executions inside it is up to you.

You control the blast radius, meaning how much one tool execution can touch, in two ways. Give the process user the least privilege it can work with, and mount just the directories your tools need. A process user with broad rights passes those rights on to the tools it runs.